# How to Get Started with Claude for Government

Claude for Government is the product that Anthropic offers with FedRAMP High authorization. An organization that wants to adopt it can work through these steps.

**Step 1: Confirm that the organization is eligible.** The product is open to U.S. government agencies at the federal, state, and local levels and to qualifying public sector organizations. Organizations that support government work, such as government contractors, can also use it.

**Step 2: Understand what staff will be using.** Claude for Government runs in the Claude Desktop app and covers Chat and Claude Code. Behind the app is a dedicated government environment, located inside Palantir's FedRAMP High boundary.

**Step 3: Submit a request.** Access begins with Anthropic's Contact Sales form. When the form asks for an industry, choose "Government & Public Sector".

**Step 4: Read the administrator guide.** Anthropic points organizations that want more information to the Claude for Government administrator guide or to its Sales team.

**What Anthropic says about approval.** Anthropic's argument is that delivery through a FedRAMP High authorized environment lets an agency build on a package that has already been assessed instead of beginning from zero. The company describes the offering as safe to deploy and fast to approve, and it states the timing this way: "Capabilities reach the mission in weeks, not years."

**Other routes.** Claude for Government is not the only way for a government organization to reach Claude. Anthropic also makes Claude available through Amazon Bedrock and Google Cloud Vertex AI.